**One of the paths in my profile grant is on a volume that's offline. Am I right that the removal still goes through?**

You are, under a specific condition. When Anthropic Sandbox Runtime on Windows (alpha) removes the user-profile read grant, a recorded path on a volume that cannot be reached, with nothing recorded that could find it when the volume returns, does not hold the removal open. Such a path comes back in the `deferred` field, which you can see with `srt-win profile forget --json`, and it is no longer recorded afterward. Be aware that the path may still carry the sandbox group's entry if the volume returns later.